A solar installer's sizing tool uses Claude Managed Agents with multiagent orchestration on. One line of work estimates roof shading while another prices panels. The shading figure looks off, and the developer wants to read that line of work alone, from start to finish.

OpenTelemetry spans from a Managed Agents session carry the session thread ID in `gen_ai.conversation.id`. Grouping spans by that attribute isolates a single thread. Sorting the group by start time puts the steps in order, so the thread reads as a transcript.

The text of the messages is present only with the Full content mode. The default, Metadata only, gives identifiers, timing, status and token counts without prompts and responses. If the developer later needs the pricing thread too, grouping by `anthropic.session.id` across traces gathers the whole session.